Three actors to look up means three copies of one query parameter in a Compliance API Activity Feed request, and the same repetition applies to several organizations or several activity types. The organization filter has a side effect: account-owned activities drop out of the results, so sign-ins and sign-outs call for a key restricted to the organization in question. The parameters, written with array brackets, are `actor_ids[]=...`, `organization_ids[]=...`, and `activity_types[]=...`.